**Hit a 429 while syncing Claude Desktop settings via the Admin API. How long should my script sleep? I was going to hard-code a full minute.**

You don't need a fixed delay, because the response supplies one. A `429` from the Admin API's `desktop_config` endpoint, the one for Claude Desktop's Enterprise Admin Console configuration, comes with a `retry-after` header. Its value is a number of seconds. Have the script read that header, wait that long, and then send the request again. The `429` status signals that your organization went past the limit of 100 requests per minute, which all of its Admin API requests share.